**Every request in my capture goes to a preserved-thinking model, so every one gets checked, right?**

Not necessarily. The Claude API's preserved-thinking check verifies `thinking` blocks that you send back against the conversation that produced them, so a request with no replayed thinking has nothing to verify. That happens in three common ways. The first request of any conversation replays nothing by definition. A model with adaptive thinking may answer a short turn without producing a thinking block, as Claude Fable 5.1 often does at its default effort. And a harness that strips thinking before sending leaves the check with nothing to look at. Count the thinking blocks in the captured assistant turns before trusting a clean result.